The due diligence data pack creation Skill, one of the Claude for Financial Services Skills in research preview (waitlist access), processes data room documents into structured Excel data packs with financials, customer lists, and contract terms. It extracts and organizes key information from CIMs (confidential information memorandums), offering memorandums, and other due diligence materials. Its outputs are a standardized financial data pack with historical and projected financials, an executive summary highlighting key investment metrics, and normalized data for comps analysis and modeling. The suggested source is due diligence or CIM documents kept in SharePoint or Egnyte.